**Q: I opened agent view by pressing `←` in a Claude Code session, then dispatched a task into another directory. Which permission mode does the new session get?**

It depends on your version. Claude Code v2.1.257 made a session dispatched from an agent view opened with `←` start in the permission mode that the target directory configures through `permissions.defaultMode`. When the directory doesn't set one, the permission mode of the session you came from applies.

Before v2.1.257, the dispatched session always started in the permission mode of the session you came from, overriding whatever the directory configured. If a project's `permissions.defaultMode` seems to be ignored in this situation, check whether you are running an older build. Agent view, the screen for background sessions, is in research preview.